**Troubleshooting: credential calls in the Claude Managed Agents vault API**

These entries apply to Claude Managed Agents (beta), in which a vault is a container of Anthropic-managed secrets and each secret is called a credential. Raw HTTP requests need `anthropic-beta: managed-agents-2026-04-01`.

**"I built a path that begins with the credential, with no vault in it."** Credential routes are nested under the vault that holds the secret. Creation is `POST /v1/vaults/{vault_id}/credentials` (CreateCredential), and enumeration is `GET /v1/vaults/{vault_id}/credentials` (ListCredentials). Both need the vault's ID.

**"I don't know the vault ID."** Call ListVaults at `GET /v1/vaults`, then inspect a candidate with GetVault at `GET /v1/vaults/{vault_id}`. If no suitable vault exists, make one with CreateVault, which is `POST /v1/vaults`.

**"I don't know what to expect from fetching one credential."** GetCredential, at `GET /v1/vaults/{vault_id}/credentials/{credential_id}`, gives back metadata about that credential.

**"I'm trying to change a credential with PUT or PATCH."** Send `POST` to the same path that GetCredential reads: `POST /v1/vaults/{vault_id}/credentials/{credential_id}` is UpdateCredential. The vault itself follows that pattern too, with UpdateVault at `POST /v1/vaults/{vault_id}`.

**"My create call and my update call look alike."** Both use `POST`, so read the end of the path. A path ending at the collection (`/v1/vaults` or `/credentials`) creates, and a path ending in an ID updates.